An engineer at a utility company wants to test whether the support agent finishes real jobs, but the billing backend can't easily be rewound and nobody can convincingly fake a frustrated customer. Anthropic acknowledges this difficulty in its article on folding subagents into a single agent loop: task-completion evals can be complex where internal systems are difficult to replay and user engagement is difficult to simulate. One approach Anthropic says has worked internally is to record timestamps on important events. Those timestamped events can later be replayed and run as targeted evals. For the utility engineer, that would mean logging when key moments occur in production, then replaying them to test a changed design. Anthropic presents this as one approach from its own experience.